On her first week leading a small backend team, Amara opens a nearly empty notes file meant to brief Claude on the project. She knows plenty about the codebase but cannot decide which parts deserve writing down.

The update guidelines of the claude-md-improver skill, from Anthropic's CLAUDE.md Management plugin, name five kinds of content worth adding to such a CLAUDE.md file, each with a reason:

1. Commands and workflows discovered, which saves future sessions from finding them again.
2. Gotchas and non-obvious patterns, which prevents repeated debugging sessions.
3. Package relationships, which are architecture knowledge not obvious from code.
4. Testing approaches that worked, which establishes patterns that work.
5. Configuration quirks, which are environment-specific knowledge.

Amara can sort what she knows into these five groups and write short entries under headings such as Build, Gotchas, Dependencies, Testing and Config.